One chart for roughly every 200-300 words is the visual density the equity research report requires. Because of that target, no chart goes unused: some support particular analytical sections, and others serve visual storytelling and page density. All 25-35 are pulled from the Task 4 zip file and placed throughout the final DOCX document by Task 5, the Report Assembly step of Anthropic's initiating-coverage skill in the `anthropics/financial-services` repository.